**Getting Claude to come back to a task later**

To have Claude return to something at a later time within the same task, a user of Claude Desktop on third-party (3P) asks for it in that task in the Claude tab. At the chosen time the app delivers a message into that task and Claude picks the work up there, whether or not the user is present. Claude may arrange this on its own as well, such as to recheck work in progress. The mechanism is called a reminder and needs version 20.12914.0 or later.